**Everyone warns me not to cache on a block that changes. But my journaling bot only ever adds to the thread, so is marking the newest block of each Claude request safe?**

Yes, with one condition. In an append-only conversation the earlier content never changes, so the block you marked with `cache_control` last turn is still there with an identical prefix. Claude prompt caching walks backward from the new final block, finds that prior write and reads it.

The condition is that each turn adds fewer than 20 blocks. The lookback checks at most 20 positions, counting the breakpoint itself, so a turn that adds 20 or more leaves the previous entry out of reach. The warning you heard concerns content that is replaced on every request, such as a timestamp.